**How was this Cowork tool call approved?**

The approval of a tool call in Cowork is recorded in a tool decision event, separately from the `tool_result` event that reports the finished execution. To get from the result to the approval in data exported through OpenTelemetry monitoring (Team and Enterprise plans), take the call's identifier from the result and search for the tool decision event that shares it. The attribute that joins the two is `tool_use_id`.